On Monday a farm-supply cooperative opened a session for its inventory agent. On Wednesday the developer gave the agent the ability to fan large audits out to many helpers, then asked Monday's session for one. It plodded through the stock files without starting a bulk job.

The ability is dynamic workflows in Claude Managed Agents (beta), set in the `workflows` member of the agent's `multiagent_20261001` block. A session copies the setting when it is created, and changing the agent later doesn't alter it. Monday's session still has workflows off, so the audit needs a new session created after the update.

Disabling behaves the same way: `workflows: {"type": "disabled"}` leaves existing sessions as they were. With workflows on, the agent also needs a `system` prompt line saying when to start a run, because no API call starts one.